**I skimmed Anthropic's customer story on Circleback. Am I remembering right that TIME singled the product out?**

Yes. Anthropic's case study says that Circleback, the meeting intelligence platform built on Claude, created an overall quality and ease of use recognized as a top pick by TIME. That is one of three results the case study lists for Circleback with Claude. The second is that Circleback saves customers hours each day while providing peace of mind. The third is that it enables companies to replace siloed tools with a shared source of truth. The case study's headline highlights repeat those two points: hours saved daily through automated meeting insights, and a shared source replacing siloed tools.